**There's a long gibberish string in Claude's streamed thinking block. Is that garbled reasoning?** *Newbie here. It showed up last, right before the block ended.*

That string is the block's signature, and it isn't reasoning text. A thinking block in a Messages API stream uses two delta types. The first carries the text of the block's `thinking` field:

```json
{"type": "thinking_delta", "thinking": "I need to find the GCD of 1071 and 462 using the Euclidean algorithm.\n\n1071 = 2 × 462 + 147"}
```

The second comes just before `content_block_stop`:

```json
{"type": "signature_delta", "signature": "EqQBCgIYAhIM1gbcDa9GJwZA2b3hGgxBdjrkzLoky3dl1pkiMOYds..."}
```

The API uses the signature to verify the thinking block's integrity. Branch on the delta's `type`, so that only `thinking_delta` text reaches your display. The thinking display setting determines what text those deltas carry.